An auction house's specialists investigate provenance with claude.ai Research, inside one project per sale. The developer who charges costs to each sale sees totals lower than expected, alongside a line that belongs to no sale.

In a Usage and Cost Analytics API report grouped by both project and project tag (beta, header `analytics-usage-cost-2026-08-24`), a Research run's cost is split. Part of it goes to rows with no project ID, while the chat's own messages still count under the chat's project.

Local work can add to that line too. Some usage from Claude Code or Cowork on a person's own computer has no project ID when it's for a project that the person can't open. The project might be deleted, outside the organization, or another person's private project. These rows are expected, so the chargeback needs to show them separately.